**`Also makes 1 edit to that file on disk.`**

A sentence such as `Also makes 1 edit to that file on disk.` can appear in the prompt that Claude Code shows before publishing an artifact, a live page on claude.ai. It signals that Claude is changing the artifact's file and publishing it in one step. Approving the prompt triggers both actions in a fixed order: Claude Code publishes the page, and then it writes the change to your file.